Network access controls govern what a Claude Code cloud session's VM can reach in Anthropic-hosted environments. Access from the VM is limited by default, and you can disable it. Disabling network access does not cut off all traffic: Claude Code can still communicate with the Anthropic API, and that channel may allow data to exit the VM. These controls describe Anthropic-hosted environments; in a self-hosted environment, network egress is your deployment's responsibility.